Josh Abdulla, Asana's Chief Customer Officer, used to produce a weekly at-risk renewals briefing for the executive team. It drew on updates from customer success managers (CSMs), who flagged at-risk renewals and updated accounts as conditions changed. With thousands of customers globally, the volume made it impossible to stay current without a dedicated person synthesizing the updates. That work was tedious and left the process reactive. Chief Product Officer Arnab Bose said in Anthropic's September 29, 2026 article, "Josh knew about problems when leaders told him, not when the data first showed it."